Version 80 is the minimum for both Chrome and Edge, version 78 for Firefox, and version 14 for Safari. Internet Explorer is not supported at all. These are the browser requirements that a team checks before building a co-browsing integration with the Zoom Cobrowse SDK, as listed among the platform prerequisites in the zoom-cobrowse-sdk skill of the partner-built Zoom plugin.